**Settings validation and `/doctor` permission checks in Claude Code**

Settings validation, added in Claude Code 1.0.82 on August 16, 2025, prevented invalid fields in `.claude/settings.json` files. The `/doctor` command took on a related job in Claude Code 1.0.97, released August 29, 2025: it validated the syntax of permission rules and suggested corrections. The first check concerned field validity, and the second concerned how permission rules were written.